On the train home, Imani remembers that she never ran the report routine her `docs` server offers. Claude Code is still open in an interactive terminal session on her office computer. Her usual workaround is to message a colleague and ask them to type the command.

Remote Control lets her do it herself. The routine is an MCP skill, a skill provided by a Model Context Protocol server. To use an interactive terminal session's MCP skills from a phone or browser, Imani connects to that session over Remote Control and asks Claude to use the skill.

In Claude Code v2.1.332 or later, she can also send the skill's command directly:

```text
/docs:pdf report.pdf
```

A skill command sent over Remote Control can load without approval, just as when it is typed at the prompt.